**Does the hold clear itself eventually?**

*I believed `on_hold` was a temporary flag that resets after any finished attempt. Our records say otherwise.*

It doesn't reset after every attempt. The Python refresh sample for Linked billing (Claude Platform OAuth, beta) sets `on_hold` before sending a customer's refresh token, and removes it in three cases only:

1. The first request failed to connect, so the token never left the process.
2. The first request got a refusal that keeps the refresh token, such as a `429`.
3. The refresh succeeded and new `ConnectionTokens` were saved. Their defaults are `on_hold: bool = False` and `hold_reason: str | None = None`.

The hold stays after a lost refresh that couldn't be recovered, after `invalid_grant`, and after a failed write of the new tokens. Later `refresh_connection()` calls for that customer then raise `RefreshOnHoldError`.